**Relative path plugin source (Claude Code marketplaces)**

A relative path plugin source is a string in the `source` field of a plugin entry in a Claude Code `marketplace.json`. It names a directory inside the marketplace, and Claude Code resolves it from the marketplace root, which is the directory that contains `.claude-plugin/`. The location of the marketplace file itself, `<root>/.claude-plugin/`, is not the starting point.

```json
{ "name": "formatter", "source": "./plugins/formatter" }
```

This entry points at `<root>/plugins/formatter`.